**Strict and flexible report templates side by side**

The strict and flexible report templates are two example output formats for Agent Skills on Claude Platform. Both use the same four headings, and they differ in how much content they fix. The strict version reads:

```markdown
# [Analysis Title]

## Executive summary
[One-paragraph overview of key findings]

## Key findings
- Finding 1 with supporting data
- Finding 2 with supporting data
- Finding 3 with supporting data

## Recommendations
1. Specific actionable recommendation
2. Specific actionable recommendation
```

The flexible version swaps in loose placeholders such as "[Tailor to the specific context]" and is followed by "Adjust sections as needed for the specific analysis type."